**When to attach the join handler in a Unity Zoom Video SDK app**

A handler for the session-join event can already be in place by the time the join call is made. One C# example for Unity arranges this by putting the subscription between two SDK calls: initialization has run, and the join has not yet been requested.

```csharp
zoomSdk.Initialize(initParams);
zoomSdk.OnSessionJoin += HandleSessionJoin;

zoomSdk.JoinSession(sessionName, userName, token);
```

Here the event is `OnSessionJoin` and the handler is `HandleSessionJoin`. The example with this placement is the Unity Session Join Pattern, found in the video-sdk skill of the partner-built Zoom plugin for Claude in anthropics/knowledge-work-plugins.